**Getting security fixes into a deployed gateway**

A security fix in a new Claude Code release doesn't arrive in a deployed gateway by itself. The operator has to change the pinned version in the image and then redeploy, because that pin decides which version of Claude apps gateway runs. For scheduling, treat it like any other service holding production credentials: whatever patching rhythm those services follow should cover the Claude apps gateway too.